**Newbie question: I have several sessions already open. If I change my agent to require approval, do they start asking on their next tool call?**

No. Updating an agent in Claude Managed Agents on Amazon Bedrock (beta) has no effect on sessions that already exist, so a switch to the `{"type": "always_ask"}` permission policy, which makes every call wait for approval, doesn't apply to them.

To bring the new policy into force, archive each existing session of that agent and start a new one in its place. The same goes for sessions of any coordinator (a multiagent setup that lists other agents) that includes this agent. Update the coordinator to name the agent's new version before you start its replacement sessions.